**Zoom plugin: Events API reference**

The Zoom plugin is a partner-built Claude plugin kept in Anthropic's knowledge-work-plugins GitHub repository, under `partner-built/zoom-plugin`. Among its files is a Zoom Events API reference, `skills/rest-api/references/events.md`, which inventories endpoints grouped by tag. Its last four tags are Tickets with five operations, Video On-Demand with nine, Video On-Demand Registrations with four and Videos with two. Every path it lists is relative to one base URL:

```
https://api.zoom.us/v2
```